**Q: I finished typing out the Rust weather server from the MCP tutorial. How do I compile it, and where does the executable end up?**

Build the Rust Model Context Protocol (MCP) weather server (tutorial revision 2026-07-28, `rmcp` crate) with Cargo in release mode:

```bash
cargo build --release
```

The compiled binary lands at `target/release/weather`. That file is what an MCP host such as Claude for Desktop launches, so you will need its location when you register the server. The `command` value in `claude_desktop_config.json` takes the binary's absolute path, in the form `/ABSOLUTE/PATH/TO/PARENT/FOLDER/weather/target/release/weather` on macOS or Linux. On Windows, add the `.exe` extension so that the path ends in `weather.exe`.